Before a department meeting, a literacy coach is checking a tiered reading lesson against the official wording of its standard. He has seen materials elsewhere that shortened standards into friendly summaries, and he wants to know whether this lesson's data holds the real text.

The lesson came from `k12-lesson-differentiation`, one of the skills in Anthropic's anthropics/k12-teacher-skills repository on GitHub. For English language arts (ELA), its reference file `references/ela.md` specifies three fields in `differentiation.json`:

- `shared.subject` is set to `"ELA"`.
- `shared.standard_code` holds the code of the CCSS-ELA standard.
- `shared.standard_text` holds the wording of that standard.

The code and the text are to be recorded verbatim, so a paraphrase in `shared.standard_text` would not follow the mapping. The skill's template for the teacher plan also asks for the standard verbatim in its header. The coach can therefore compare that field word for word with the CCSS-ELA standard.